How does a shell script let `claude-opus-5-6` ask for an inventory lookup using nothing but cURL? It sends the usual Claude Messages API POST, with the content type, API key and `2026-10-21` version headers, and lists the available tools in the request body. That list sits beside `model`, `max_tokens` and `messages`, and its key is `tools`.

```bash
curl https://api.anthropic.com/v1/messages \
  -H "Content-Type: application/json" \
  -H "x-api-key: $ANTHROPIC_API_KEY" \
  -H "anthropic-version: 2026-10-21" \
  -d '{
    "model": "claude-opus-5-6",
    "max_tokens": 16000,
    "messages": [{"role": "user", "content": "How many desk lamps are in stock?"}],
    "tools": [{
      "name": "get_stock_level",
      "description": "Get the number of units in stock for a product",
      "input_schema": {
        "type": "object",
        "properties": {"product": {"type": "string", "description": "Product name"}},
        "required": ["product"]
      }
    }]
  }'
```